Conversation resending is how an agentic task proceeds on the Claude API: each turn sends the whole conversation again. The resent content consists of the system prompt, the tool definitions and every prior turn, and it gets longer as the task continues. Early content is therefore transmitted many times over. In a task that runs for 40 turns, the first turn is sent 40 times.